**Q: I looked up the API hostname for Claude Platform on AWS and got Amazon addresses, nothing in `160.79.104.0/23`. Did I misconfigure DNS?**

Your DNS is behaving as expected. Claude Platform on AWS sends API requests to an AWS endpoint with this form:

```text
aws-external-anthropic.{region}.api.aws
```

Substitute your workspace's AWS region for `{region}`. That hostname resolves to AWS IP address ranges, which AWS publishes in its VPC user guide. The range `160.79.104.0/23` belongs to Anthropic's inbound IP addresses, the ones a network connects to for the Claude API, Claude Console and claude.ai. Those inbound addresses don't apply to API requests made through Claude Platform on AWS.